**Splitting a Claude Code task into parallel pieces**

Some jobs divide into parts that can run side by side: several competing implementations written at once, one diff reviewed along separate dimensions, or different areas of a codebase searched simultaneously. Claude Code can handle these in parallel and have the main session gather the results afterward. The feature that carries out the separate pieces is called subagents.